An operations manager at a catering company mistyped an address while inviting a colleague to the company's Claude Console organization, and the invite went to the wrong person. He would rather cancel it now than wait three weeks for it to expire.

An organization Admin can revoke an invitation from the Claude Console Members page. Invited users are listed there with a "Pending" badge, which is how he finds the entry. The steps are:

1. Open platform.claude.com/settings/members and locate the "Pending" member with the mistyped address.
2. Click the trash can icon to the right of that listed user.
3. In the "Revoke invitation?" modal, click "Revoke" to confirm.

He can then invite the correct address with the "+ Invite" button. Only organization Admins can manage Console invitations, so he must be logged in with that role.